Testing costs for a tax-form explainer kept climbing, and the developer suspected a mistake. He was hunting for a cheaper Claude API configuration, yet each failed test sent him to a more expensive setting on his strongest candidate model.

This is expected in the staircase walk over model tier × effort. The walk enters at the top tier's low-effort cell, which is that tier's cheapest, and steps right to higher effort on a fail. Cost pruning depends on an incumbent: the passing cell recorded with cost c*, after which only cells projected under c* are probed. Until the first pass, no incumbent exists, so the rightward walk along the top row is cost-unbounded by construction.

That exposure is the price of using the top row as a regime probe, which shows whether the eval lies within the models' capability at all. Only the entry probe itself is budget-bounded.